`anthropic_oidc_audience` is a Claude Code Action input meant only for federation rules that expect an audience other than the default. Under Workload Identity Federation, the action requests its GitHub OIDC token with the audience `https://api.anthropic.com` unless told otherwise. The federation rule in the Claude Console should therefore expect that value or leave the audience unmatched.